# The order of work inside one tool-use turn

When a response on the Claude Messages API contains tool calls, a Python loop that uses async tools has several jobs, and their sequence matters. (An async call is one answered first with `"status": "running"` and later with a second result. `wait` is the tool Claude calls when it has nothing to do until a result arrives.)

**First, hold or collect.** A hold happens only if every call in the response is `wait`. It lasts until the first running call finishes, or until the smallest of your maximum and the calls' integer `timeout_seconds` inputs has passed. If `wait` arrives beside other calls, the limit is 0: the loop picks up whatever has already finished and moves on.

```python
limit = 0
if all(call.name == "wait" for call in calls):
    timeouts = [call.input.get("timeout_seconds") for call in calls]
    limit = min([MAX_WAIT_SECONDS, *(t for t in timeouts if isinstance(t, int))])
```

**Second, start the new calls.** Each non-`wait` call gets one of three first results. A slow tool whose work was handed to the background gets `"status": "running"`. A quick tool runs inline and gets an ordinary final result. A missing input, an unknown tool name or the tool's own exception gets `"status": "failed"`. A risky tool checks its approval and values against your own records before any work starts.

Wrap each call separately. An exception that left the loop here would lose both Claude's response and the late results collected in the first step:

```python
except Exception as error:
    first_results.append({"type": "tool_result", "tool_use_id": call.id,
                          "content": f"{type(error).__name__}: {error}", "status": "failed"})
```

**Last, write to `messages`.** Claude's response is appended, followed by one `user` message of results. Since nothing was stored earlier, an error during the hold can't leave an unanswered call in the conversation.